The beehiiv connector for Claude, which links a beehiiv workspace to Claude, includes tools for working with automations. Two concern steps: `add_automation_step` and `delete_automation_step`. One concerns triggers, `delete_automation_trigger`. Two more deal with the email content of an automation, `get_automation_email_content` and `edit_automation_email_content`, while `get_automation` is named for the automation itself. All six appear in the tool list on the connector's Claude marketplace page.